`write:plugins` lets an Enterprise Admin API key upload plugins, delete them, and change installation settings, but it doesn't cover the Plugins API's read endpoints. Calling those as well means selecting `read:plugins` alongside it. Write and delete scopes on these keys all follow this pattern and leave read endpoints out, with a single exception: `write:ip_allowlist` also reads the organization's IP allowlist, whose endpoints are in beta.